**Q: My agent just reads a document with one MCP tool, transforms it with another and writes it somewhere with a third. Why does that eat so many tokens and feel so slow?**

You're seeing the cost of direct tool calling. In a Model Context Protocol (MCP) host, each direct invocation is a round trip: the model generates a tool call, the client executes it, and the full result flows back into the model's context. Chain three tools, and each intermediate result passes through the model, consuming tokens and adding latency. Programmatic tool calling is the alternative pattern: the model writes code that calls the tools in a sandbox your client implements, and only the final result returns.